A support engineer named Aiko is reading logs from a customer's Zoom scheduling service. Some requests failed around the moment the access credentials were being renewed, and she must explain why.

The service uses the `TokenBroker` from the Zoom plugin's distributed meeting fallback reference (`anthropics/knowledge-work-plugins`), which caches a shared token and refreshes it under the distributed lock `zoom:s2s-token:refresh`. A caller that cannot get this lock follows a short fallback path:

```ts
if (!gotLock) {
  await sleep(200);
  const retryCached = await this.cache.get('zoom:s2s-token');
  if (retryCached && retryCached.expiresAtMs - Date.now() > 30_000) {
    return retryCached.accessToken;
  }
  throw new Error('token_refresh_lock_contention');
}
```

It sleeps 200 ms and reads the cache once more. The token is returned only if it has more than 30 seconds left, a looser margin than the 60 seconds required on the first read. In any other case the broker throws `token_refresh_lock_contention`. That error tells Aiko the lock was unavailable and no token with enough life was cached 200 ms later.